Claude Code cloud sessions run on a cloud VM, persist across devices, and keep going when you disconnect. A task you submit from a laptop can be reviewed later from a phone. The two ways of running Claude Code on your own machine behave differently. A local session doesn't continue after you disconnect. A local session with Remote Control, which lets you chat with it from claude.ai or the mobile app, continues only while the session stays open on your machine.